**I have a lockfile and no stray install commands, yet the Claude plugin directory still reports "Installs code in a way the directory can’t check". What else triggers it?**

Two file problems share that finding. The first is a lockfile the directory can't check, and a server's lockfile counts too. Example causes are a Git source, `overrides`, `workspaces`, a second lockfile, or an `.npmrc`. Fix it by following the directory's lockfile rules; for npm, those include keeping `package-lock.json` as the only lockfile and taking every package from the public npm registry.

The second is a text file the directory can't read. Save it as UTF-8 under 4 MiB, or remove it. For organizations with Verified status, the scan refuses a new plugin with either problem, or an update that adds one.